The `.msix` package is the Windows installer format that administrators should use for Claude Desktop with Claude for Government. Two features are available only when the app is installed from it: Cowork, which is the agentic workspace in Claude Desktop, and Advanced file analysis in Chat. On devices that still have a legacy `.exe` install, the replacement should be a current version of the `.msix`.